Once an admin changes the Claude Tag configuration, Claude's replies at the top level of a Slack channel start reflecting the new setup beginning with the next message in that channel. Threads already running behave differently and keep their original skills, plugins, and custom instructions. The top level updates because, outside threads, Claude uses one long-lived session that the next channel message causes it to replace. That session is called the channel session.